The gateway in front of a parcel-locker network's backend forwards only the HTTP headers on an approved list. Since agent notifications began passing through it, the server behind can't tell whether they're authentic. The engineer has to know which names to add.

Every Claude Managed Agents webhook delivery (the feature is in beta on the Claude API and Claude Platform on AWS) carries three headers:

| Header | Content |
| --- | --- |
| `webhook-id` | The same value as the payload's top-level `event.id`. It stays the same on every retry, so it works for deduplication. |
| `webhook-timestamp` | Stamped when that delivery attempt is signed and regenerated on each retry. |
| `webhook-signature` | The signature that the receiver verifies. |

The gateway should let all three through. One caution for logging: `webhook-timestamp` is the clock for the attempt, while the time of the event itself is the payload's `created_at`.